Word counts per turn feed the progress chart in a novel-writing companion, which is built on the beta types of the Anthropic Python SDK. After upgrading to v2, pyright underlines the line that reads each message's text by key.

`BetaMessageParam` is now a union of three role types, and `content` is optional in one of them, `BetaSystemMessageParam`. That is why pyright reports `message["content"]`. Either read avoids the report:

```python
content = message.get("content")

if message["role"] != "system":
    content = message["content"]
```

A second check is also specific to `BetaMessageParam`: `clear_at` and `output_config` are keys of `BetaSystemMessageParam`, so a user or assistant message can't have them. Both changes affect type checking only, and neither applies to the non-beta `MessageParam`.